An analyst left Gustavo's finance team last week and has been removed from the company's Claude Enterprise organization. Colleagues remember that she had made several useful Plugins for herself, but nobody recalls their names.

Gustavo's administrator can look them up with the `owner_user_id` query parameter of List Plugins (`GET /v1/organizations/plugins`) in the Claude API. It returns only the Plugins in one member's personal plugin marketplaces. The value is the member's ID, prefixed `user_`, and a removed member's ID is accepted, so the analyst's departure does not block the query.

```bash
curl 'https://api.anthropic.com/v1/organizations/plugins?owner_user_id=user_01WxYzAbCdEfGhJkMnPqRsTu' \
    -H 'anthropic-version: 2026-10-21' \
    -H "Authorization: Bearer $ANTHROPIC_API_KEY"
```

The Plugins API is limited to Claude Enterprise. Claude Platform (Claude Console) organizations and organizations with HIPAA readiness enabled do not have it.